Inspecting a shell command before Claude Code runs it means reading the JSON that a hook script receives on stdin. If Claude is about to run `npm test` with the Bash tool, the script sees:

```json
{"session_id": "abc123", "cwd": "/Users/sarah/myproject", "hook_event_name": "PreToolUse", "tool_name": "Bash", "tool_input": {"command": "npm test"}}
```

The command text sits at `tool_input.command`, because `tool_input` carries the arguments Claude gave the tool. The tool's name is in `tool_name`, and the triggering event is in `hook_event_name`. The event that delivers these fields is `PreToolUse`.